**A DNS cache that counts as an open door**

A puzzle-contest site runs entrants' solver code through agents whose sandboxes are meant to stay off the internet. Months ago, the cluster team added NodeLocal DNSCache to speed up lookups. Now self-hosted Claude Managed Agents is moving up from 0.16.0.

On Kubernetes with `egress.mode` set to `closed` or `gateway`, that add-on can prevent work from running. After an upgrade from 0.16.0 or earlier, sandboxes don't start if they can reach either of these:

- the internet over IPv6
- node-level DNS, such as NodeLocal DNSCache

The operator shouldn't wait for failed sandboxes to reveal the problem. Run the platform's startup checks yourself, and close any route that they show to be open, including the path from sandboxes to the node's DNS cache.